Having read a fresh memo scaffold, a supervising attorney in a family law clinic wants a short set of choices for what should happen next, fitted to this case.

The memo skill of the legal-clinic plugin in Anthropic's claude-for-legal repository tells Claude to close with a next-steps decision tree, as defined in the `## Outputs` section of CLAUDE.md. The tree has five default branches: draft the X, escalate, get more facts, watch and wait, and something else. The skill treats these as a starting point rather than a lock-in, and has Claude customize the options to what it just produced. It states the division of roles directly: "The tree is the output; the lawyer picks." At the end of a `/legal-clinic:memo` run, the attorney sees the tailored branches and chooses among them.